**The `resources/read` result in MCP 2026-07-28**

A `resources/read` result is what a Model Context Protocol (MCP) server returns when an application reads a resource. This example uses protocol version 2026-07-28:

```json
{
  "jsonrpc": "2.0",
  "id": 2,
  "result": {
    "resultType": "complete",
    "contents": [
      {
        "uri": "calendar://events/2027-06",
        "mimeType": "application/json",
        "text": "{\"busy\":[{\"startDate\":\"2027-06-03\",\"endDate\":\"2027-06-04\"}]}"
      }
    ],
    "ttlMs": 60000,
    "cacheScope": "private",
    "_meta": {
      "io.modelcontextprotocol/serverInfo": {
        "name": "calendar-email-server",
        "version": "1.0.0"
      }
    }
  }
}
```

The result has `"resultType": "complete"` and a `contents` array whose item holds `uri`, `mimeType` and `text`. It also includes two caching hints, `ttlMs` and `cacheScope`, plus the server's name and version under `io.modelcontextprotocol/serverInfo` in `_meta`.